A brewery-compliance-free corner of the craft world, a tasting-notes writer for small breweries, has been live for months. Its developer recently sent Anthropic an update to the app and now sees **Not approved** beside it, and she isn't sure whether the word refers to the app or the update.

Statuses for Linked billing apps (a beta feature that lets customers link organizations and pay for requests) appear on the Claude Console's OAuth apps page, https://platform.claude.com/customers/oauth-apps. Two of them apply to either the app or a change to it. **In review** means Anthropic is still reviewing one of those. **Not approved** means Anthropic finished reviewing the app or the change and didn't approve it. Since she submitted a change, the label can describe that change. **Testing** marks an app that hasn't been published, and **Active** marks a live app that any eligible customer can link.